**Q: Mythos 5 in Claude Security: any news on verification for cyber work?**

There was a mention of it. When Anthropic announced on August 21, 2026 that Claude Mythos 5 was available in Claude Security, it also said it was "sharing plans to expand our Cyber Verification Program." Note the tense: Anthropic presented the expansion as plans that it was sharing on that date, so the statement describes an intended expansion of the Cyber Verification Program. Anthropic mentioned these plans in the same sentence as the $35M fund it was launching to help secure open-source software. The lead item of the announcement was the public beta of Mythos 5 in Claude Security for security teams on Claude Enterprise plans.